**Q: I'm archiving Zoom recordings to S3 and trying to settle on a naming scheme for the files. How does the Zoom plugin for Claude name them in its example?**

The S3 archiving example in the Recording & Transcription guide of the partner-built Zoom plugin (anthropics/knowledge-work-plugins) builds the object key, the name a file is stored under in the bucket, like this:

```javascript
const key = `recordings/${meetingUuid}/${file.file_type.toLowerCase()}.${file.file_extension}`;
```

Every key starts with `recordings/`, followed by the meeting's UUID, so the files from one meeting share a prefix. The file name itself is the recording's `file_type` converted to lowercase, then a dot, then the file's `file_extension`. The guide's `archiveToS3` function creates this key and passes it, along with the download stream, to its S3 upload helper.